A marketing agency caps spending on each client's research job and wants an account manager alerted when a job stops at its cap. After the manager raises the cap, a second stop should alert them again.

The `session.budget_reached` webhook in Claude Managed Agents (beta) does this. It fires when a session reaches its budget and pauses. For each budget value you set, it fires at most once, and changing the budget arms it again.

Suppose the session's budget amount is "500". Amounts are in cents, so that is $5. The session reaches it, pauses, and triggers `session.budget_reached`. The event will not fire again for that value. If the manager changes the budget to "1000" ($10) and the session later reaches that amount, the event can fire once more. The agency subscribes its endpoint to this event and sends the alert from the handler.